The sheet-music retailer's catalog server listens on both plain HTTP and HTTPS inside the network. While exposing it to staff in claude.ai, a developer has to pick which internal address to write down, and asks whether the choice matters.

He is configuring an MCP tunnel in Claude Enterprise, which offers a private Model Context Protocol (MCP) server as a custom connector. The entry he is writing is a route: a name he chooses, pointing to one server's internal URL. That URL can be HTTP or HTTPS.

The choice does matter. TLS encrypts each request from Anthropic as far as the proxy (`mcp-proxy`), which decrypts it there. With an `http://` route, the remaining hop from the proxy to the MCP server is unencrypted. He wants to avoid that plain hop, so he points the route at the catalog server's HTTPS URL.